**Admin API key**

An Admin API key is the credential required to call the Usage & Cost Admin API, which serves an organization's Claude API usage and cost data. You obtain the key from the Claude Console, and it has the format `sk-ant-admin...`. Three handling rules apply: store the key in an environment variable, rotate it regularly, and never commit it to version control.